**Beta headers on Claude Platform**

Beta headers give a developer access to experimental features and new model capabilities before those become part of the standard API. One example is `advisor-tool-2026-03-01`, the header that the Messages API requires for the advisor tool. That tool, currently in beta, lets an executor model consult a higher-intelligence advisor model for strategic guidance during generation.